"Who decides which of our services may start an agent?" asks a developer at a veterinary clinic chain. She is building an agent that reorganizes appointment schedules, using Claude Managed Agents (in beta) on Claude Models on Google Cloud (Anthropic managed), and she has begun sketching her own list of permitted callers.

On this platform, Google Cloud IAM (Identity and Access Management) controls access to Managed Agents. Permission for the scheduling service, or for a colleague, is granted and withdrawn through IAM roles in Google Cloud.

Two limits come with that arrangement. An IAM role applies to every workspace in the Google Cloud project, so workloads with different trust levels belong in separate projects. Revoking Google Cloud access also leaves running sessions and scheduled deployments going. Stopping one takes the Managed Agents stop steps, which begin with a `user.interrupt` event sent by itself.